`ZOOM_CLIENT_ID` and `ZOOM_CLIENT_SECRET` should not be required for core diagnostics with Zoom's Probe SDK, and neither should account-level OAuth tokens. This instruction is in the probe-sdk skill reference of the partner-built Zoom plugin for Claude, in the GitHub repository anthropics/knowledge-work-plugins. The two keys that it says not to demand are:

```
ZOOM_CLIENT_ID
ZOOM_CLIENT_SECRET
```

The rule is stated for core Probe diagnostics, which work without Zoom Marketplace credentials.